**Q: Three of us wrote one Agent Skill together. One person says "box," another says "field," I say "control." Does that actually matter to Claude?**

It matters, because consistent wording helps Claude parse and follow a Skill's instructions. Settle on a single term for each concept and apply it across the whole Skill. For your case, use "field" every time and drop "box," "element," and "control." Do the same pass for other concepts. Write "API endpoint" throughout instead of alternating with "URL," "API route," or "path." Write "extract" throughout instead of switching among "pull," "get," and "retrieve." With several authors, agree on the list of terms first and then edit each person's part to match it.